The cleanup check for a removed Helm install of a Claude Enterprise MCP tunnel lists pods and Secrets in one command, here for the name `mcp-tunnel`:

```bash
kubectl -n mcp-tunnel get pods,secrets
```

Nothing from the install should appear, apart from renewal pods that stay on Argo CD. A failed setup Job, or its pods, may remain. In that case, remove the Job and its objects:

```bash
kubectl delete job,sa,role,rolebinding,netpol -n mcp-tunnel \
  --field-selector metadata.name=mcp-tunnel-setup
```